A policy analyst at a social app company is briefing leadership on which rules for children's online safety apply where, and which ones are tied up in court.

The currency watch in Anthropic's claude-for-legal product-legal plugin, a list of fast-moving product law verified in May 2026, gives a starting map. It recorded the UK AADC as in force. It recorded the California AADC (AB 2273) as enjoined and said the current status of *NetChoice v. Bonta* should be verified. Beyond those two, it noted multiple other state AADC-style laws pending or in force. At the federal level, it flagged KOSA and other children's online safety bills as changing frequently, with their status needing a check. The analyst therefore confirms the California litigation and the federal bills before putting either in the briefing.